At a language school, a developer is building an archive page that should show each recorded lesson's video and transcript with their sizes. He wonders what Zoom sends once a recording is ready.

According to the WebSockets event reference in the Zoom plugin, a partner-built Claude plugin in Anthropic's knowledge-work-plugins repository, the `recording.completed` payload object has what he needs. It carries the meeting details `id`, `uuid`, `host_id`, `topic`, `start_time` and `duration`, along with `total_size`, `recording_count` and a `recording_files` array. Each file entry can include `id`, `meeting_id`, `recording_start`, `recording_end`, `file_type`, `file_size`, `download_url` and `status`.

He can tell video from transcript by `file_type`, with values such as `MP4` or `TRANSCRIPT`. The example transcript entry has fewer fields than the video entry:

```json
{
  "id": "file124",
  "file_type": "TRANSCRIPT",
  "file_size": 52428800,
  "download_url": "https://zoom.us/rec/download/..."
}
```